**Getting a Zoom access token from account credentials in Node.js**

Obtaining a Zoom access token from an account ID, client ID and client secret takes one POST to `https://zoom.us/oauth/token`. The request's content type is `application/x-www-form-urlencoded`, its `Authorization` header is `Basic` followed by the base64 of `clientId:clientSecret`, and its body is:

```javascript
body: `grant_type=account_credentials&account_id=${accountId}`
```

The Zoom Plugin for Claude, in Anthropic's knowledge-work-plugins repository, shows this request as the first step of its example function `getZoomClient(accountId, clientId, clientSecret)`.